An engineering manager has just finished connecting his AI agent to his team's test data. Before he tells the team it works, he wants proof, and he also needs to know how to refer to each project in later questions.

The TestDino Plugins README gives a check for this, to be used after adding the TestDino MCP server (the service that links the agent to TestDino), reloading the client and opening a new chat. He sends this prompt:

```text
Use the TestDino connector. Call health and tell me which projects I have access to.
```

The reply should contain three things: his identity, the connector scope, and the `projectId` values he can use in follow-up prompts. If project access is missing, TestDino's advice is to reconnect with a token that has the correct scope.